**Q: I assumed the content-strategy skill in Anthropic's Small Business plugin would build my posting calendar and make the graphics too. Is that what it does?**

No. Its output is strategic only, so it does no calendar scheduling and produces no creative assets. The content-strategy skill, part of the Small Business plugin in the GitHub repository anthropics/knowledge-work-plugins, works at the decision level. It analyzes your sales data to find top performers and slow movers, then layers in seasonality, meaning how demand shifts with the time of year. The result is a prioritized 30-day content brief that tells you what to push, what offers to run and what to hold. Asset generation belongs to a separate skill, `social-content-engine`.